`type: "custom"` marks an entry in a Claude Managed Agents agent's `tools` array as a tool that you define yourself. The entry carries a `name`, a `description`, an `input_schema` for its arguments and a `permission_policy`. It can share the array with the built-in `agent_toolset_20260401` entry. This TypeScript call to the beta agents API declares `run_tests`, whose one required input is the string `test_path`.

```typescript
const agent = await client.beta.agents.create({
  name: "Code Reviewer",
  model: "claude-opus-5-6",
  tools: [
    {
      type: "agent_toolset_20260401",
      default_config: { enabled: true, permission_policy: { type: "auto" } },
      configs: [
        { name: "web_fetch", enabled: false },
        { name: "web_search", enabled: false },
      ],
    },
    {
      type: "custom",
      name: "run_tests",
      description: "Run the test suite",
      input_schema: {
        type: "object",
        properties: {
          test_path: { type: "string", description: "Path to test file" },
        },
        required: ["test_path"],
      },
      permission_policy: { type: "auto" },
    },
  ],
});
```